**Worked example: comparing cache settings on Claude Fable 5.1 and Claude Fable 5.2**

A team runs an issue-triage agent on the Claude API, and a person pauses on about 10% of turns. The team wants to know which prompt cache setting to try and whether the answer depends on the model. Anthropic's 20-issue triage measurements give a starting point. The options are the 5-minute cache, the 1-hour cache, and keep-alive, meaning the 5-minute cache refreshed by periodic requests that re-read the prefix.

*Step 1: 5 minutes or 1 hour?* On Claude Fable 5.1 the break-even was 3.1% of turns paused. Ten percent is past it, and the session means agree: $4.50 for the 5-minute cache, $2.96 for the 1-hour cache. Claude Fable 5.2 showed $4.16 and $2.82.

*Step 2: add keep-alive.* It averaged $2.36 on Claude Fable 5.1 and $2.29 on Claude Fable 5.2, the lowest on each.

*Step 3: test other schedules.* With a 6-minute pause on every turn, keep-alive still led: $2.62 against $3.01 and $22.89 on Claude Fable 5.1, and $2.50 against $2.61 and $20.36 on Claude Fable 5.2 (1-hour, then 5-minute). With no pauses the models differed. Claude Fable 5.1 favored keep-alive at $2.29, below $2.42 (5-minute) and $3.09 (1-hour). Claude Fable 5.2 favored the plain 5-minute cache at $2.18, below $2.23 (keep-alive) and $2.66 (1-hour).

*Step 4: note the conditions.* Claude Fable 5.2 ran at `high`, its default effort level on the Messages API. It was billed at list prices of $8 input and $40 output per million tokens, with a 1-hour cache write at $16.